Inkbox, a plugin in the Claude marketplace, includes WhatsApp support under one condition: WhatsApp must be enabled for the user's Inkbox identity, meaning the communication identity that the assistant uses. Once it is enabled, the listing says, the assistant can read WhatsApp conversations and reply to messages. Reading and replying are the two WhatsApp actions the listing names.